Setting a spend limit on a workspace or on a whole organization from code is possible for some Claude Console organizations, though not all, because access comes through an early-access preview. An organization in the preview uses its admin credential and can also read, list and delete those limits. The Anthropic SDK accessor for this work is `.spend_limits`, under `client.beta.organization`.